**What "Firm" includes and excludes in the invoice-chase reminder example**

The invoice-chase skill belongs to Anthropic's Small Business plugin, published on GitHub in anthropics/knowledge-work-plugins. Its reference file firm-reminder.md pairs a score, `repeat-late`, with a tone, Firm, and shows the resulting reminder email to an invented customer, Smith LLC, which was late on 3 of its last 4 invoices. Comparing what that email contains with what it avoids shows how the example understands a firm tone.

| Part of the email | What the example includes | What it avoids |
|---|---|---|
| Overall voice | Firm but professional wording | Threats and caps |
| Room for the customer | An invitation to reply if there is a question about the invoice | Sounding apologetic |

The firmness is visible from the subject line, which opens with "Past due notice" and then lists the invoice number, the sum owed and the count of days overdue. For Smith LLC it reads "Past due notice: Invoice #1038 — USD 450 (47 days overdue)".

Near the end, the email gives the customer an opening: "If there's a question about this invoice, reply to this email and I'll sort it out quickly." The example's notes call this "a professional out" and point out that it is offered without being apologetic. The owner offers to resolve a question, and the sentence contains no apology for asking to be paid.

Even with a customer who has paid late several times, the example stops short of threatening language. Its own summary of the tone is "Firm but professional — no threats, no caps."